Agent and deployment webhook events, vault credential injection scoping, reverse pagination, agent overrides and event delta streaming reached Anthropic's command-line tool together on 2026-06-30. These Managed Agents capabilities were listed as a single API feature entry in the anthropics/anthropic-cli project. The release that delivered them was `ant` CLI 1.14.0, which shares its date with 1.13.0.